**One output folder per session**

Say an agent writes a report in `/workspace` and its `docker run --rm` sandbox then exits. In the Claude Managed Agents (beta) spawn-script example, the report is still retrievable, because `/workspace` is a mounted host folder created for that session. Expect more than the report there: the folder also gathers the downloaded `skills/` tree and any intermediate files. Any host directory can act as the parent. The example uses `/host/outputs`, first creating the folder and then mounting it with `-v "/host/outputs/$ANTHROPIC_SESSION_ID":/workspace`.

```bash
mkdir -p "/host/outputs/$ANTHROPIC_SESSION_ID"
```